Six months is the span of a roadmap Anthropic offers for going from champion teams to deployment across a whole organization. Advice on picking an initial use case and on structuring the evaluation of a pilot accompanies it. All of this appears in the guide Anthropic announced in April 2026 on deploying Claude Cowork.